Planning a model switch for an airline crew-handbook assistant, an analyst takes each candidate's input price and multiplies by a tenth to get the cost of rereading the stored handbook. The shortcut came from the assistant's current model, Claude Fable 5.

It does not transfer, because the prompt caching read rate, a percentage of base input price, varies by model. Claude Fable 5 charges 10%. Claude Fable 5.2, Claude Fable 5.1, Claude Mythos 5.2 and Claude Mythos 5.1 charge 2.5%. Claude Opus 5.6, Claude Opus 5.5, Claude Sonnet 5.6 and Claude Sonnet 5.5 charge 5%.

Per million cached tokens read, that works out to $1 on Claude Fable 5 ($10 input), $0.20 on Claude Fable 5.2 ($8), $0.20 on Claude Opus 5.6 ($4) and $0.10 on Claude Sonnet 5.6 ($2). Each model needs its own rate.